A commercial rate that has been removed from a Claude for Manufacturing setup blocks the lines that depended on it, so Claude is instructed to tell the user which lines each removed rate will block going forward. The affected rates take the state "not set", and that happens only once the user has given an explicit yes. Phrases like "remove the labour rate" and "clear our rates" start this action in the plugin's `onboarding` skill.